The Notion connector is listed in the Claude marketplace with the description "Connect your Notion workspace to search, update, and power workflows across tools." According to that listing, connecting Notion to an agent lets the agent work from the same context as the team and other agents. The listing names three basic actions: searching the workspace, creating and updating pages, and saving work back to Notion.